Retention in strict tool use, the Claude API feature enabled by `strict: true` that makes tool inputs follow a JSON Schema, ends for prompts and responses with the API response itself. Exceptions exist. Prompts and responses can be retained when the model in use has data retention requirements of its own that apply, and when retention is needed to comply with law or to combat misuse. Tool schemas follow a separate rule and are cached for up to 24 hours since last use.